`organization_not_enrolled_in_beta` is an error code that the Claude API beta reference pairs with HTTP status 400. It signals that the beta required by the endpoint is not enabled for the organization, and the message names the beta value. The `details` field holds a `BetaOrganizationNotEnrolledInBetaErrorDetails` object:

```json
{"error_code": "organization_not_enrolled_in_beta"}
```